**Q: How do I keep one MCP server's tools permanently available in Claude Code? And do I have to reconnect by hand when a server hiccups at startup?**

For the first, set `alwaysLoad` in that server's MCP (Model Context Protocol) config entry:

```json
"alwaysLoad": true
```

Claude Code 2.1.121 (April 28, 2026) added this option. When it is `true`, every tool from that server skips tool-search deferral and is always available.

The same release addressed your second question. MCP servers that hit a transient error during startup began retrying automatically, up to 3 times, instead of staying disconnected. That retry was described for transient errors at startup, and it is capped at 3.